**Extra prompts about running code on older versions**

On older releases of Claude Code, you could be asked about the remaining tool calls in running code once Claude had started another piece of code. The auto mode classifier's approval of that newer code didn't rule these prompts out. This applied to Code Mode, an experimental feature where the tool calls come from JavaScript that Claude writes. The behavior dates from before v2.1.327, so updating Claude Code to v2.1.327 or later reduces how many of these prompts you see.